`model` and `execution_identity` are two fields to fill in when creating an agent with Claude Managed Agents on Amazon Bedrock, a beta offering. `model` holds the inference profile ID of a Claude model, for example `us.anthropic.claude-sonnet-5-5` in a US region. `execution_identity` names the AWS IAM role that the agent's sessions run as unless a session names another, and Amazon Bedrock requires it. Spelling depends on the SDK language: C# and Go write `Model` and `ExecutionIdentity`, while Java and PHP write the role field as `executionIdentity`.